**Claude Sonnet 5.6 on Bedrock: fallback credit or not?**

It depends on which Bedrock platform you call. Fallback credit, the Messages API beta that lowers the cost of retrying a refused request on another model, has two separate Bedrock model lists with no overlap:

| Platform | Models (beta) |
| --- | --- |
| Amazon Bedrock (bedrock-runtime) | Claude Fable 5.2, Claude Opus 5.6, Claude Sonnet 5.6 |
| Amazon Bedrock | Claude Fable 5.1, Claude Mythos 5.1, Claude Fable 5, Claude Opus 5.5, Claude Opus 5, Claude Sonnet 5.5 |

Claude Sonnet 5.6 is supported through bedrock-runtime and isn't on the other Bedrock list. On both platforms, the token is bound to your caller identity because there are no workspaces.